A bicycle-parts startup has just chosen a new inventory system, and Dev, its only operations hire, faces weeks of typing in every item, every size and colour, and every list of components. The information already exists, scattered across the company's online shop, a spreadsheet of prices from a supplier and the engineers' drawings.

The system is Katana Cloud Inventory, inventory management software for product businesses, and its listing in the Claude marketplace addresses this under the heading "Set up fast." According to the listing, Katana in Claude can build products, variants and BOMs (bills of materials, the component lists behind each product) from three kinds of starting material: the business's website, a supplier price list or engineering drawings. Dev can therefore work from the documents he already has and build the records from them.